**Q: Don't I have to fine-tune a model to get better classification accuracy? A colleague suggested RAG with Claude instead, and I don't see why retrieval would help with labeling.**

Fine-tuning is not the only route. Retrieval-augmented generation (RAG) here means finding training examples similar to the new input and adding them to Claude's prompt. The Claude Cookbook guide "Classification with Claude", which classifies insurance tickets with Claude Haiku 5.5, gives three reasons this works well:

- Similar past examples help Claude distinguish categories that are semantically close.
- Few-shot learning, where examples are supplied in the prompt, improves accuracy without fine-tuning.
- Retrieval is dynamic, so each query gets the examples most relevant to it.

In that guide, each new ticket is paired with the 5 most similar of 68 training tickets.